Defining a Model Context Protocol (MCP) server in a Claude Messages API request without a toolset for it breaks a validation rule of the beta MCP connector. So does pointing two toolsets at the same server, or writing a toolset for a server the request never defines. The API enforces a one-to-one pairing: each entry in `mcp_servers` is referenced by exactly one `mcp_toolset` in `tools`, and each toolset's `mcp_server_name` matches the `name` of a defined server.